**`client.Beta.Files` in the Anthropic Go SDK**

`client.Beta.Files` is where the Anthropic Go SDK (anthropic-sdk-go) exposes the beta Files API. It has five methods: `Upload`, `List`, `GetMetadata`, `Download` and `Delete`. All five take a `context.Context` as the first argument and return two values, a result and an `error`. The table pairs each method with its HTTP request.

| Method | Request |
|---|---|
| `Upload` | POST /v1/files |
| `List` | GET /v1/files |
| `GetMetadata` | GET /v1/files/{file_id} |
| `Download` | GET /v1/files/{file_id}/content |
| `Delete` | DELETE /v1/files/{file_id} |